**`No data arrived` in a timeout message**

`No data arrived`, when it appears in Claude Code's `Request timed out` error, means that the body idle timeout ended the request. That timeout is a limit separate from the request timeout set by `API_TIMEOUT_MS`. More generally, if the message continues past `Request timed out` and names an environment variable, the fix is to do what the message says.